**Q: My understanding is that updating a Claude API telemetry destination uses POST on the destination's own path, and deleting uses that same path. Is that right?**

Yes, on both counts. A telemetry destination is an OpenTelemetry destination registered for the organization, and both operations target its path:

```
POST /v1/organizations/telemetry_destinations/{destination_id}
DELETE /v1/organizations/telemetry_destinations/{destination_id}
```

The `POST` is the update. It changes the destination's settings, its state, or which workspaces it covers. The `DELETE` removes the destination, and it also deletes the destination's workspace list along with it, so that list does not survive the deletion.